Someone browsing the Claude marketplace for a plugin from Amazon Web Services will find one at claude.com/marketplace/plugins/aws-context. That entry shows the label "Anthropic verified" and credits Amazon Web Services as the company that made it. The plugin listed at that address is named AWS Context.